A bare `{"type": "browser_toolset_20260801"}` entry in a Claude API request leaves `read_console`, `read_network`, `file_upload` and `javascript_exec` switched off. Before changing that for any of them, confirm that the task calls for it and that your application's code for executing browser actions supports it. When both are true, opt in through the `configs` map of the browser use tool:

```json
{"type": "browser_toolset_20260801", "configs": {"read_console": {"enabled": true}}}
```